`Variant.errors` tallies the attempts of one compared version that were not scored in a hillclimb eval. The hillclimb/v2 `state.json` gives it this optional shape:

```ts
errors?: { total: number, by_class: { [cls]: number }, truncated: number }
```

It draws on two inputs: failed attempts from `errors.jsonl`, and rows marked `status:truncated`. The report displays them as a "WARNING N not scored" badge. None of them ever enter the means.